**Budget and refusal: the stops that fail new calls**

The budget and a refusal are the two stops that cause new calls to fail on the primary thread of a Claude Managed Agents (beta) session with async tools. A call is how a script uses a tool, and under the other stops a script's new calls can run. Calls that fail for these two reasons leave no event behind. In the refusal case, the failures last until the agent produces a response that isn't a refusal.